Kenji writes tooling on top of the Model Context Protocol (MCP) and holds no maintainer role. He thinks an older capability has been fully superseded by a newer one and should be retired, but he assumes only insiders can suggest that, so he just grumbles to colleagues.

He can raise it himself. The MCP Feature Lifecycle and Deprecation policy lets any contributor propose a deprecation, an extension of a deprecation timeline, or a restoration to Active. The vehicle is a Specification Enhancement Proposal (SEP), and it must have a sponsor. Kenji's deprecation SEP would identify the feature, give the rationale, document the migration path or state that none is required, and specify a minimum deprecation window of at least twelve months. Proposing does not settle the matter, because approval rests with the Core Maintainers.